The Floot plugin, which lets Claude build and host websites and mobile apps, includes a group of tools for working with projects, files and code. For projects there are `create_project` and `list_projects`. For files there are `list_files`, `edit_file`, `copy_file` and `delete_file`. The group also contains `apply_patch` and `add_dependency`. All eight appear in the tool list on Floot's Claude marketplace listing.